The EFS grace period covers requests, and it lasts up to 24 hours. It applies in Enterprise Frontier Safeguards (EFS, in beta) while Anthropic can't write to a customer-owned Amazon S3 bucket that holds Sealed Safety Data. During that period, requests to the workspace keep working. After it, Anthropic might refuse them. The 24 hours are an upper limit, so a team shouldn't count on having the full day.